**First week with the Plugins API. I have a Git repo full of plugins. Which call registers it as a marketplace?**

None of them; that step happens in claude.ai. Creating a plugin marketplace, connecting it to a repository and deleting it are all done there. The Plugins API, available to Claude Enterprise organizations only, does not offer those operations.

Once the marketplace exists, the API can read it. List marketplaces with `GET /v1/organizations/plugin_marketplaces` or fetch one with `GET /v1/organizations/plugin_marketplaces/{marketplace_id}`, both under the `read:plugins` scope. For an organization-owned marketplace, `POST /v1/organizations/plugin_marketplaces/{marketplace_id}` sets the default installation setting, the value used by plugins in it that lack their own organization-wide setting. A member's personal marketplace returns `403` from that call.